**Agentic coding tools and legacy modernization**

Agentic coding tools, meaning AI systems that act as autonomous coding agents, can modernize legacy codebases, according to Anthropic's guide on scaling agentic coding. The guide says that teams across industries can more easily migrate COBOL, SAS, and other outdated systems to modern backends. It describes the effect on timelines as "turning multi-year projects into months-long initiatives."